**Header names without values in a Claude Tag credential listing**

A header name with no value beside it, `{"name": "Authorization"}`, is what Anthropic's sample listing of a Claude Tag Bundle's credentials shows for a bearer credential. The missing value is expected, because the Claude API's beta List Bundle Credentials endpoint never sends back a secret. The entry sits in a `headers` array next to `"type": "bearer"`, and both belong to the credential's `auth` object:

```json
"auth": {"headers": [{"name": "Authorization"}], "type": "bearer"}
```